**Web tools on a self-hosted Claude Managed Agents server**

Web tools let an agent search the web or fetch from it. On a self-hosted Claude Managed Agents server, you must turn them on before any agent can search or fetch. The set of web tools that exists depends on the server's inference provider. That provider also affects agent definitions, where you set an agent's model, system prompt, and versions: some of the fields there depend on it.